A recruiting tool has Claude browse public job boards. After a turn with two browser calls, the developer sends back only the output of the last one, and the Claude API rejects the request.

The browser use tool (`browser_toolset_20260801`) requires an answer for every call. The application puts one `tool_result` per `tool_use` block in a new `user` message. Each result points to its call through `tool_use_id` and echoes that block's `toolset_name`. For a click followed by typing:

```json
{
  "role": "user",
  "content": [
    {
      "type": "tool_result",
      "tool_use_id": "toolu_01D7FLrfh4GYq7yT1ULFeyMV",
      "toolset_name": "browser",
      "content": "Clicked element ref_3."
    },
    {
      "type": "tool_result",
      "tool_use_id": "toolu_01Ez4kLb1nQ2vXo8sJ9pWm3c",
      "toolset_name": "browser",
      "content": "typed: install"
    }
  ]
}
```

A short text acknowledgment is enough for actions like these, but leaving any call unanswered causes the next request to be rejected.